Before letting Claude near years of field notes and photographs, a graduate student in ecology wants a complete list of the operations it would have available on her computer.

The marketplace listing for the Filesystem extension, which lets Claude read and write local files, names 14 tools. Sorted by name, they fall into groups:

- Four begin with read: `read_file`, `read_text_file`, `read_media_file` and `read_multiple_files`.
- Three begin with list: `list_directory`, `list_directory_with_sizes` and `list_allowed_directories`.
- The other seven are `write_file`, `edit_file`, `create_directory`, `directory_tree`, `move_file`, `search_files` and `get_file_info`.

According to the listing, the set can be used to navigate directories, read file contents, and write new files or modify existing ones. For the student, the practical point is that Filesystem is not limited to reading, since writing and modifying files are among its stated uses.